No second API call is needed when a job spans more than one Agent Skill, for example analyzing sales data and presenting the results. A single Claude Messages API request can carry Anthropic's `xlsx` and `pptx` Skills plus a `custom` Skill you uploaded, together with the code execution tool that Skills require. In the Python SDK, each Skill is an entry with `type`, `skill_id` and `version` in `container["skills"]`.

```python
client = anthropic.Anthropic()

skills = [
    {"type": "anthropic", "skill_id": "xlsx", "version": "latest"},
    {"type": "anthropic", "skill_id": "pptx", "version": "latest"},
    {
        "type": "custom",
        "skill_id": "skill_01AbCdEfGhIjKlMnOpQrStUv",
        "version": "latest",
    },
]

response = client.messages.create(
    model="claude-opus-5-6",
    max_tokens=4096,
    container={"skills": skills},
    messages=[
        {"role": "user", "content": "Analyze the sales data and build a presentation"}
    ],
    tools=[{"type": "code_execution_20250825", "name": "code_execution"}],
)
```